**Review notes: a support inbox pipeline that used Claude API tools in the wrong places**

**Background.** The pipeline sends each incoming message to Claude for three jobs: translate it into English, summarize it, and choose a queue and priority. Tools, in the Claude API, are operations described by a schema that Claude can request by emitting a structured call.

**What we saw.** Translation and summaries were slow to appear, and some messages landed in the wrong queue.

**Finding 1: tools with nothing to run.** Translation and summarization had been wrapped as client tools. Each tool call adds at least one extra round trip, and on lightweight work that overhead can be larger than the work itself. Claude can handle translation, summarization and general-knowledge questions from training alone. Both jobs were also one-shot exchanges without side effects, which leaves a tool no operation to perform.

**Finding 2: a decision with no tool.** Routing went the opposite way. Claude explained its choice in a paragraph, and this regular expression pulled out the queue:

```
queue:\s*(\w+)
```

The pattern missed replies that were phrased differently. Needing a regex to recover a decision from model output is a clear signal that the decision should have been a tool call.

**Changes.**
- Translation and summarization became plain requests with no tools.
- Routing became a tool named `route_message` whose schema has `queue` and `priority` fields. The router needs a JSON object with those specific fields, and a tool schema enforces that shape. The application now reads the arguments from the `tool_use` block.